**Q: What if my client asks for a task and the MCP server doesn't support tasks?**

SEP-1686, the Model Context Protocol tasks proposal created 2025-10-20 (a historical record of the experimental feature in the `2025-11-25` specification), degrades gracefully through a race. The client waits for both the original response and the `notifications/tasks/created` notification. Without task support, no notification arrives and the original response wins. With support, the notification typically arrives first or about simultaneously, and polling begins.

The proposal's non-normative TypeScript pseudocode, written against the v1 SDKs, shows the race:

```typescript
return Promise.any([
  result, // Blocks for result
  (async () => {
    // Blocks for a notifications/tasks/created with the provided task ID
    await this.protocol.waitForTask(this.taskId);
    return await taskHandler(this.taskId);
  })(),
]);
```

Here `result` is the original response and `taskHandler` polls the task.